To look up a member ID, a group number or a plan type, or to check which plans they hold, a Claude user can ask a connector that has their insurance coverage on hand. The same connector answers questions about money: medical claims, pharmacy claims, the amounts the user paid and a summary of spending. These coverage and cost questions are handled by Flexpa, a health records connector in the Claude marketplace.